**Which extra beta header turns on outcomes in Claude Managed Agents?**

None. Outcomes, the Managed Agents feature in which a grader scores the agent's artifact against your rubric until it passes or the loop ends, need no additional header. The SDK sets the `managed-agents-2026-04-01` beta header automatically on every `client.beta.sessions.*` call. That covers both `client.beta.sessions.create(...)`, which makes the session, and `client.beta.sessions.events.send(...)`, which delivers the `user.define_outcome` event. If you go through those SDK methods, there is no header for you to add and no outcome-specific flag to look up.